**Watching my Claude Managed Agents event stream, I see a thread called `anthropic.advisor` that I never created. What is it, and how do I spot the advice?**

That thread is an advisor consultation. Each time the session's primary thread asks its advisor model for guidance, the platform spawns a thread named `anthropic.advisor`, and the thread terminates itself when it is done. The advice reaches the primary thread as an `agent.thread_message_received` event.

The field that carries the reserved name depends on the event. On lifecycle events such as `session.thread_created` and `session.thread_status_terminated`, look at `agent_name`. On the delivery event, look at `from_agent_name`. To pick out advice in Managed Agents (beta), match `agent.thread_message_received` events whose `from_agent_name` is `anthropic.advisor`.